**Trimming the `/model` picker to your own list**

Custom rows in Claude Code's `/model` picker are normally appended to the built-in lineup, and any that duplicate a built-in model are left out. To remove everything else instead, including the built-in entries, `availableModels` rows, gateway-discovered models and the `ANTHROPIC_CUSTOM_MODEL_OPTION` entry, set `replaceBuiltInOptions` to `true` inside `modelPicker` (v2.1.242 or later). Two rows still remain beside yours: **Default** and the model the session is currently using.

```json
{"modelPicker": {"replaceBuiltInOptions": true, "options": [{"model": "us.anthropic.claude-sonnet-4-6", "label": "Sonnet (production)"}]}}
```